**A message that opens with a mention, sent through `ant`**

Text such as `@oncall` at the very start of a string is ordinary content to a person, but Anthropic's `ant` CLI takes it as the name of a file to inline whenever it appears in a structured flag value or a stdin body. To have the Claude API receive the at-sign itself, put a backslash before it and leave the value unquoted or single-quoted. The escape is `\@`.

```sh
ant messages create --model claude-opus-5-6 --max-tokens 1024 \
  --message '{role: user, content: \@oncall please summarize this note}'
```